Assistant turns from Claude models with preserved thinking, among them Claude Opus 5.5, Claude Sonnet 5.5, Claude Haiku 5.5 and Claude Fable 5.2, should be sent back to the Claude API exactly as they arrived. Dropping the thinking blocks from such a turn can make the request fail, or it can cost more output tokens. Compaction adds a special case: turns that an application keeps after the compaction's summary follow their own rules for when thinking is returned and when it is removed, and a request containing them can still fail.